Verifiers in Verifiable React, the todo sample in anthropics/cwc-workshops, are the modules that inspect a mounted component or feature and report checks on it. They are independent of the components they inspect. As a result, adding a new kind of verification takes two steps: add a file and register it. No component changes are needed. Visual diff, perf budget and i18n are the sample's examples of kinds that could be added this way.